An operations director has little time each morning and wants the gist of a defect report at the top, while his quality team still needs every detail. The `ncr-writeup` skill of the Claude for Manufacturing plugin, which writes nonconformance reports, follows the plant's preference on this point. It reads the **Report depth** line of the `## Plant context` block, which takes one of two values, `summary-first` or `full`. If the line is absent, the depth is `full`.

With `summary-first`, a short summary sits above the full document and covers what was found, what it affects and what happens next. The setting moves nothing out and drops nothing, so every required field remains in the document below. The director can read the summary while the team works from the complete report.